**Recovery after a disconnect with no mention required**

Sometimes the machine running a Claude Tag session in Slack stops and Claude starts up on a different one. In that case you don't have to mention `@Claude`; just wait until it posts in the thread. Claude re-checks what it did earlier before continuing, since uncommitted changes may be gone. The sign of this situation is an edited disconnect message whose new text is "I've restarted on a fresh machine. Uncommitted changes from before the restart may not have carried over, so I'll re-check my work before continuing. No need to mention me."